Busy professionals who want work to keep moving without having to prompt an assistant constantly are the audience for an Anthropic app in which Claude makes the first move. Anthropic calls Claude's role there a proactive agent: Claude approaches the user first and, according to Anthropic, knows what needs that person. The app is named Claude Duet.